**`ANTHROPIC_BASE_URL` alone doesn't replace a claude.ai subscription**

`ANTHROPIC_BASE_URL` routes Claude Code requests through an LLM gateway, but setting it by itself leaves the subscription in charge. When there is no gateway credential and no company sign-in, a saved claude.ai login is still the active credential. The requests pass through the gateway, and the subscription's usage limits and billing continue to apply to them.